**Looking for a billing exception class in Java, PHP or Ruby**

Searching these Claude API SDKs for a class that represents a 402 billing error turns up nothing, since the status has no class of its own. The way to detect it is to catch the broad error-response class and inspect the status. Ruby offers `status` on `APIStatusError`, PHP offers `status` on `APIStatusException`, and Java offers `statusCode()` on `AnthropicServiceException`.

```ruby
begin
  # Claude API call
rescue Anthropic::Errors::APIStatusError => e
  raise unless e.status == 402
  # check payment details
end
```